**Questions and Answers on the Zoom Plugin's Meeting SDK macOS Guide**

The partner-built Zoom plugin for Claude, published in Anthropic's knowledge-work-plugins GitHub repository, contains a Meeting SDK macOS Guide for developers working with Zoom's Meeting SDK (software development kit) on macOS.

*Which SDK package was the guide checked against?*
Its validation snapshot, the record of what was covered and checked, names the local package `zoom-sdk-macos-6.7.6.75900`. That package was checked with `ZoomSDKSample` and native macOS app sources.

*A team wants a custom user interface. Should it begin there?*
No. The guide advises reaching a stable default UI flow before anything else. Custom UI comes afterwards and is added incrementally, as are advanced controls.

*Does the documentation coverage include both interface options?*
Yes. Default UI and custom UI pages are both listed, along with get-started, integrate, start/join/auth paths, service quality and error-code pages.

*What API reference material does the snapshot include?*
Three kinds are named: class/protocol maps, globals/functions pages, and file-level references.

*An app has just moved to a newer macOS Meeting SDK release. What needs checking?*
The guide singles out the immersive, share and annotation feature paths and says to validate them after each SDK upgrade. An app upgrading from `zoom-sdk-macos-6.7.6.75900` to a later release would validate all three, and would do so again at the following upgrade.